# Questions and answers: what happens during a redraw in a Claude Code mod

A render site is a place where a Claude Code mod draws, such as a pane or the band above the prompt. A redraw means that Claude Code runs the mod's `ui.render` hook again and shows the result. A mod requests one with `$.ui.invalidate('ui.render')`.

**My data changes many times a second. Do I need to limit my calls?**
No. Call `$.ui.invalidate` whenever the data changes, because Claude Code throttles a site's redraws for you. Calls that exceed the limit are coalesced into one redraw.

**Which value does a coalesced redraw show?**
The current one. The hook runs a single time and reads the data at that moment. If a counter moved from 4 to 9 between two redraws, the user sees 9 and never sees 5 through 8.

**Can I animate faster by invalidating more often?**
You can't. The redraw limit caps the speed of any animation.

**Will frequent redraws erase what someone is typing in my `Input` field?**
Not if the hook passes the same `value` prop on every run. This JavaScript field keeps the user's text through any number of redraws:

```javascript
Input({ key: 'search', label: 'Search', value: '' })
```

Passing a different `value` is how a mod deliberately swaps the user's text for its own.

**A `Client` in my site failed. Must I request a redraw to remove it?**
Not when your mod handles the `ui.fault` event. After your `ui.fault` hooks return, Claude Code runs `ui.render` once more, and on that run your hook can omit the `Client`. The extra run depends on your mod handling `ui.fault`.